**Drafting the system prompt for an agent with dynamic workflows in Claude Managed Agents (beta). How should the sentence about starting runs be phrased? Current draft: "Use a workflow run for each request."**

Give it a condition. Your draft sends every request into a run, and each agent in a run uses tokens, so small tasks would carry that cost too. Runs should be reserved for tasks that need them, meaning work with many pieces. Something like this draws the boundary:

```
Start a workflow run only when the job has many pieces, such as hundreds of documents. Otherwise do not start one.
```

Don't delete the line to solve the problem, since workflows shouldn't be enabled without it. If the agent turns out to be a simple one, leave workflows off; on the `multiagent_20261001` type that means `workflows: {"type": "disabled"}`.